**Q: I have an attachment id in my Claude Code mod, so I assumed I could pass it to `$.prompt.media` from anywhere. I get `no prompt.submit in flight carries an attachment under that id`. Why?**

Holding the id is not enough. In a Claude Code mod, `$.prompt.media` has to be called inside a `prompt.submit` hook, and specifically inside the one whose `e.attachments` lists the `id` that you pass. If you call it outside that hook, or with an `id` that the running hook's `e.attachments` doesn't list, Claude Code reports this error. Move the call into the `prompt.submit` hook and take the `id` from that hook's own `e.attachments`. For the exact definition of `$.prompt.media`, look it up in the types for your build.